Overnight, a podcast-hosting service lets Claude Opus 5.5 work through a backlog of code fixes. The developer wants to know what harder thinking buys before paying for it.

Effort, a level chosen per request on Claude Platform, trades cost for intelligence. Anthropic measured Claude Opus 5.5 alone on its internal benchmark of 370 repository tasks on September 19 to 20, 2026:

| Effort | Attempts solved | Cost per attempt (USD) | Attempts per task |
| --- | --- | --- | --- |
| `low` | 74.8% | $0.35 | one |
| `medium` (default) | 86.6% | $0.84 | five |
| `high` | 88.4% | $1.38 | five |
| `xhigh` | 91.1% | $4.11 | one |

The largest gain lies between `low` and `medium`, while `xhigh` adds a few points at several times the price. The `low` and `xhigh` rows rest on a single attempt per task.